For `aws` or `vault` to see its credentials while Claude Code runs it under Bash sandboxing, the place where the tool stores them has to become readable, since the sandbox hides it unless told otherwise. Opening it grants read access to every sandboxed command. You make the change in user settings, except where your organization allows it only through managed settings, in which case an administrator handles it. The list that takes the tool's location is the sandbox's `filesystem.allowRead`.